**Migration notes: moving a Claude Enterprise plugin from GitLab sync to API uploads**

A team keeps an organization-owned plugin in a marketplace (a container of plugins) whose source is `gitlab`, and wants its build pipeline to publish through the Plugins API instead. The API is available to Claude Enterprise organizations only.

**The current marketplace cannot be the target.** Of the four sources, `github`, `gitlab` and `public_git` synchronize plugins from a Git repository that the owner connected. Such a marketplace takes no uploads, since the next synchronization would undo them. Only `manual` marketplaces hold uploaded plugins.

**Pick the destination.** API uploads need a `manual` marketplace owned by the organization. A developer's personal `manual` marketplace is filled in claude.ai and will not do. When the pipeline names no marketplace, the upload lands in the library marketplace, which is organization-owned, `manual`, and created by its first upload.

**Versioning stays the same.** A synchronization created an immutable version, and each API upload does too.

**Serving changes when content scanning is on.** For an unpinned organization-owned plugin:

| Origin of the version | When members are served it |
| --- | --- |
| Git synchronization or a save in claude.ai | Might wait for its content scan; otherwise at once |
| Plugins API upload | Normally at once |
| Published by a member or an administrator | Served and pinned when the publish goes through |

Immediate serving has a cost: members can be left without the plugin during the scan and after a failed one.

**Retire the old copy in Git.** The API cannot delete a synchronized plugin, so make the change in the repository.